The Code-stage principle in "How Anthropic secures its AI-native software development lifecycle," published July 21, 2026 by Anthropic Deputy CISO Jason Clinton, has two parts. First, shifting left (moving security earlier in development) means closing the loop between discovering a vulnerability and updating the instructions that customize how Claude generates code. Second, teams should limit the blast radius and what an agent can access with hard boundaries as appropriate, which he calls the Principle of Least Agency. Clinton also observed that remote coding, once used mainly to contain intellectual property, was being adopted by more mature AI coding teams as a way to contain agents.